**`client.Organization.Federation.Rules` in the Anthropic Go SDK**

`client.Organization.Federation.Rules` is the group of methods in the Anthropic Go SDK (anthropic-sdk-go) that manages an organization's federation rules. It has five methods: `New`, `Get`, `Update`, `List` and `Archive`. The `New` method takes a context and an `anthropic.OrganizationFederationRuleNewParams` body, sends POST /v1/organizations/federation_rules, and returns a `*anthropic.FederationRule` together with an error.

```go
client.Organization.Federation.Rules.New(ctx context.Context, body anthropic.OrganizationFederationRuleNewParams) (*anthropic.FederationRule, error)
```